An entry made with `/client-comms-log --add`, a skill mode in Anthropic's legal-clinic plugin (anthropics/claude-for-legal), carries a summary of 2-4 sentences on what happened and what was substantive. Action items run both ways: what the student owes the client, with a deadline, and what the client owes the student, with expected timing. A follow-up due date is included if applicable. A notes field holds anything that matters but fits nowhere else, such as language used, emotional tone or family dynamic observed.